A developer at an event-staffing agency on Claude Enterprise is building a tool that finds old Claude projects worth reusing as templates. She plans to drop its credential into the team chat so that two contractors can test locally, assuming it shows only what the owner who created it can see.

It shows more than that. Reading projects through the Compliance API takes a Compliance Access Key with the `read:compliance_user_data` scope. A key with that scope can read every chat, file, project and session transcript in every organization that the key covers, including content the primary owner has not seen.

Such a key deserves the same handling as production database credentials. It goes in a secrets manager, and the tool loads it from there. It never goes in source control or SIEM forwarder configuration.